Priya builds a dashboard for a social media agency. Every incoming post must be scored by her sentiment function, but she keeps adding capital-letter pleas to her prompt, hoping Claude will comply. The Claude API offers a direct control: the `tool_choice` parameter, which specifies how Claude calls the tools it is given. Setting `type` to `tool` forces one particular tool, and the tool's name must then be supplied in `name`:

```python
tool_choice={"type": "tool", "name": "print_sentiment_scores"}
```

With this Python setting, Claude Haiku 5.5 always calls `print_sentiment_scores`. Model support matters here. Claude Opus 5.5, Claude Sonnet 5.5 and Claude Fable 5.1 reject forced `tool_choice` with a 400 error. On those three, Priya would use `{"type": "auto"}` with an explicit instruction naming the tool, add `"strict": true` to the tool definition, or use structured outputs (`output_config.format`).